**What the AWS account needs before agents can call models on Bedrock**

Before a self-hosted Claude Managed Agents server can call a model through Amazon Bedrock, enable that model in the AWS account. Next, grant permissions to the AWS identity that signs the server's calls, covering inference profiles as well as the models themselves. The two permissions to grant on those resources are `bedrock:InvokeModel` and `bedrock:InvokeModelWithResponseStream`.